A genealogy site's Python backend reads an agent's research progress with its own `requests` loop. Now and then a worker hangs far longer than the read timeout that was set, and the developer proposes rewriting the loop in `httpx`.

The rewrite wouldn't help. Both `requests` `timeout=(c, r)` and `httpx.Timeout(n)` are per-chunk read timeouts. They reset with every byte received, so a connection that trickles data can block indefinitely without ever tripping them.

For receiving events from a Claude Managed Agents session (one run of an agent), the SDK methods are the better choice over hand-rolled HTTP. `sessions.events.stream()` delivers output in real time, and `sessions.events.list()` fetches the session's events. If raw-HTTP polling has to stay, a hard deadline needs `time.monotonic()` tracked at the loop level, with an explicit exit.